**I assumed Claude's thinking blocks were throwaway debug text that only travels from the API to me. Wrong?**

That's mistaken on both counts. The thinking blocks in a Claude API response come with summaries and signatures, and your application can send the blocks back to the API. A tool loop is one place where there are blocks to return.

The summary isn't the full thinking, which is why the billed number doesn't match the text you can see:

```json
{
  "usage": {
    "input_tokens": 64,
    "output_tokens": 505,
    "output_tokens_details": {
      "thinking_tokens": 163
    }
  }
}
```

In this response, 163 of the 505 billed output tokens went to thinking. A block from an earlier turn that stays in the context is billed as input at the full thinking's length, not the summary's.